Hiro has two GitHub logins: a personal one for hobby projects and a managed one that his employer, a logistics company, issued to him. He is about to link his work code to Claude, and his browser is currently signed in to the personal account.

His employer uses GitHub Enterprise Cloud with Enterprise Managed Users (EMU), and Claude's GitHub integration has specific guidance for that setup. Users in such an organization should connect GitHub while two conditions hold: they are signed in with their managed account, and they have an active single sign-on (SSO) session. Hiro should therefore switch from the personal login to the managed account, make sure his SSO session is active, and only then connect GitHub to Claude. This guidance applies to organizations on GitHub Enterprise Cloud with EMU.